A backend developer at a sports club uses a plugin in her TypeScript Agent SDK service. Her application already manages the MCP connections that the plugin declares, so on every deploy she deletes the plugin's `.mcp.json` from a copied folder.

The `skipMcpDiscovery` field of `SdkPluginConfig`, the object used to load a plugin, replaces that step. When it is `true`, the SDK loads skills, hooks, agents and commands from the plugin but does not read its `.mcp.json` or its manifest `mcpServers`. It is meant for applications that own the plugin's MCP connections.

```typescript
plugins: [
  { type: "local", path: "./my-plugin", skipMcpDiscovery: true }
];
```

The flag is an optional boolean set on each plugin's own entry. The `type` must be `'local'`, since only local plugins are currently supported.